**Briefing: Anthropic's July 2026 article on Thomson Reuters**

*The document.* "Working at the frontier: How Thomson Reuters builds AI for high-stakes professional work" is an Anthropic article dated July 8, 2026. It sets out why Joel Hron, CTO of Thomson Reuters, considers Claude Fable 5 a critical evolution in what is possible with AI for knowledge work. The products it lists are Claude Platform, Claude Enterprise and Claude Code.

*Conditions for trust.* Hron's team has settled on four things a model must do before Thomson Reuters trusts it.

- Citations have to be checked. Working as part of the CoCounsel Legal system, the company's legal AI platform, the model validates what it cites before findings go to a human for final review.
- Long runs have to stay on track. The model needs good context management and must hold steady across long chains of tool calls.
- A person has to be part of the work. Hron wants the human involved in developing the work product, as opposed to an agent producing an answer in one shot.
- New work has to become possible. The model should free up time for things the team had no bandwidth to tackle before.

*Use inside the company.* Thomson Reuters staff use Claude tools in their own jobs too. Product, operations and business teams turn to Claude Cowork for process automation and light prototyping. Employees rely on Claude Code for two purposes: getting up to speed on code bases and building long-running agents.